Balancing cost and performance led Nate Schmidt's team at Cursor to split work between models, an arrangement he described in July 2026 as the most effective setup they had run. Routine work went to faster, lighter models. On what he calls "the p99 of problems," the really gnarly ones, Schmidt optimizes for time to solution. For those cases, where capability is the constraint, the team brought in the model he considers best for Cursor's hardest problems, Claude Fable 5.